**Do I paste GitHub's signing keys into Claude Platform to trust Actions tokens?**

*I was about to download a key set and upload it for workload identity federation.*

For GitHub Actions there is nothing to paste. Register a federation issuer through the Admin API and set `jwks` to `{"type": "discovery"}`, together with GitHub's token URL and a name. With the Python SDK:

```python
issuer = client.beta.organization.federation.issuers.create(
    name="github-actions",
    issuer_url="https://token.actions.githubusercontent.com",
    jwks={"type": "discovery"},
)
```

Hold on to `issuer.id`, because the federation rule you write next refers to it through `issuer_id`. This endpoint is OAuth-only: supply an `org:admin` token in `ANTHROPIC_AUTH_TOKEN`. An `sk-ant-admin...` key won't be accepted, and the SDK prefers `ANTHROPIC_API_KEY` when both variables are set.